Three times this month, an editor at a small magazine has told Claude that the house style spells out numbers under ten. Each time the draft gets fixed, and in the next thread the digits are back.

With Claude Tag, the likely cause is that the correction was said once inside a thread, without any sign that it was meant for the channel going forward. The fix is to save it to Claude's memory, the notes Claude can use in later threads, with the phrase "remember for this channel":

`@Claude remember for this channel: spell out numbers under ten, because that is our house style`

This form suits corrections, preferences, and the reason behind a decision. Corrections are valuable feedback, since they help Claude's work in that channel improve over time. The editor can check the result by giving Claude a similar draft in a new thread.